Before planning an agent project, Tomás, a platform engineer, wants to confirm that an administrator really changed the organization's agent option as promised in a meeting. The administrator is on leave.

He can check the activity feed of the Claude API by calling `GET /v1/compliance/activities`. Organization setting changes arrive as `ClaudeOrganizationSettingsUpdated` activities, each with an `updates` array of changed settings. The entry he needs has the `type` `managed_agents_enabled`, which records a change to the organization's managed agents setting:

```json
{
  "type": "managed_agents_enabled",
  "current_value": true,
  "previous_value": false
}
```

Here `previous_value` is the setting just before the change and `current_value` is the setting just after it. Each is an optional boolean or null, so Tomás should handle a missing or null field as well as `true` and `false`.